Consider a service that calls Claude through Amazon Bedrock's `bedrock-mantle` endpoint and wants Claude Sonnet 5.6. Its first step is to look for that model among the endpoint's supported models. If Claude Sonnet 5.6 is absent, the service has to change endpoints, though only after checking support for each feature it uses, such as token counting. The destination is the endpoint that serves the `InvokeModel` and `Converse` APIs and matches the ID `global.anthropic.claude-sonnet-5-6`, namely `bedrock-runtime`.